**Where does a new test go? A decision guide for anthropic-sdk-csharp**

The CLAUDE.md file of anthropic-sdk-csharp, Anthropic's official C# SDK, expects each behaviour change to arrive with a test that fails without the change and passes with it. The questions below decide where that test lives.

**Are you adding a new internal class?** Write dedicated unit tests for it. End-to-end coverage alone does not meet the guide's expectation.

**Is the test a `*MultiClientTest` wrapper?** These wrappers subclass the generated service tests, and they are the one kind of hand-written test that belongs in `Services/` or `Models/`. Every other hand-written test goes outside those folders. The rule exists because `detect-breaking-changes` compiles what `main` holds in the two folders and ignores the branch's version, which means that a test there that no longer compiles cannot be fixed from a branch.

**Does it cover the MEAI adapters?** The SDK has two of them. Put the test in `AnthropicClientExtensionsTestsBase` and it runs against both. Reserve the derived classes for cases that are specific to one flavour.

**Does it change environment variables?** Add it to `[Collection("EnvVarMutating")]`. That xunit collection is defined with parallelization disabled. The test must put the variables back as it found them.

**Does it redirect `Console.Error`?** Add it to `[Collection("console stderr")]`, which all such tests share so that they don't interleave with one another. This test also restores what it changed.